To look at Zoom data requests without creating or changing them, an app has three APIs under one read permission. It can list the history of data requests, list the files that are downloadable for an export data request, and get the download link for a data access request file. The Zoom plugin in Anthropic's `anthropics/knowledge-work-plugins` repository places them under the Zoom Account classic OAuth scope `data_request:read:admin`, which permits viewing and downloading data request information.